Refused Claude API requests can be retried in three ways: with a fallback credit, with the SDK middleware, or with server-side fallback, usually written as `fallbacks: "default"`. A codebase gains such retry code when its migration target is Claude Sonnet 5.5 or 5.6, Claude Opus 5, 5.5 or 5.6, or Claude Fable 5, 5.1 or 5.2. The command that adds it is `/claude-api migrate`, the model migration subcommand of the `claude-api` skill.